**After canceling a Message Batch, I want to resubmit only the requests that never ran. I assumed `request_counts` would list them. Where are they?**

`request_counts` gives totals, not identities. In the Claude API, its `canceled` field tells you how many requests in the Message Batch were canceled:

```json
"request_counts": {
  "canceled": 10,
  "errored": 30,
  "expired": 10,
  "processing": 100,
  "succeeded": 50
}
```

Here you know that 10 requests were canceled, but not which 10. To identify them, go through the individual results within the batch and pick out the canceled ones. Expect that some requests may have completed despite your cancel call, since in-progress, non-interruptible requests can finish before cancellation is finalized.